Vulnerability triage is described as a bottleneck in Anthropic's article "Preparing your security program for AI-accelerated offense," and the reason given is that it requires expert review and classification. Anthropic lists three ways a frontier model can speed it up. The model can deduplicate new findings against the existing backlog, it can use its knowledge of the organization's assets to estimate exposure, and it can draft remediation tickets in which the affected code paths are already identified.